**Children of `anthropic.session.turn`**

The Claude API's `anthropic.session.turn` OpenTelemetry span, one per Managed Agents turn, can have these children:

- `anthropic.model_request` spans.
- An `anthropic.compaction` span per compaction that completes in the turn.
- A tool span each time the API runs a tool, with some exceptions.
- MCP client spans, other than those for tool calls.
- An `anthropic.session.turn` span for each turn on another thread that this turn or its reply starts.
- An `anthropic.session.outcome_evaluation` span per iteration of an outcome evaluation that the turn starts.